**There seem to be a lot of ways to steer Claude in the Claude Agent SDK. Which ones actually edit the system prompt and which don't?**

Two mechanisms change the system prompt directly: `append`, which adds your instructions after the `claude_code` preset (the Claude Code CLI's prompt), and a custom prompt string, which you write in full.

An output style, a saved set of instructions for Claude's role, tone and output format, changes the instructions Claude Code gives Claude for every response.

The rest work outside the system prompt. The SDK reads CLAUDE.md and injects its content into the conversation as project context, so it shapes behavior alongside whichever system prompt you chose. Skills, hooks and permissions also influence behavior without being part of the system prompt.